**Q: My understanding is that the first stage of the anthropics/healthcare fraud-detection workflow uses no model at all. Is that so, and what comes after it?**

Yes. The workflow has three stages, Detect, Adjudicate and Synthesize, and Detect has zero model involvement. It runs the deterministic sweep in `scripts/screen.js` and writes `referrals.detect.json` into the run directory named by `$FRAUD_OUT_DIR`.

Adjudicate follows, with agents reviewing the findings that require judgment. The last stage, Synthesize, assigns one agent per provider to write the investigator narrative, and it also carries out novel-lead discovery with adversarial verification.